**Useful for routing, insufficient for trust**

Knowing that a request came from Cowork, Claude Code, or claude.ai, and from a browser, phone, desktop app, command line, or code editor, helps an Inference hooks server in a Claude Enterprise organization route it. Anthropic doesn't verify what an app says about itself, however, so a security-critical policy can't rest on these labels alone. The product is in `source.application` (commonly `claude-ai`, `claude-code`, `cowork`), and the app kind is in `source.client` (`"mobile"`, `"desktop"`, `"web"`, `"cli"`, `"ide"`).